A high school English teacher has thirty students working with an AI writing tutor at once. If one of them types something alarming, he wants to know whether he will hear about it during class or days later.

In MagicSchool's safety moderation layer, the alert is immediate, according to Keanon O'Keefe, the company's Senior Product Manager for AI Trust, Safety, and Quality. He explained the sequence to Anthropic. As a student uses one of MagicSchool's tools, the messages that student enters are moderated in real time. MagicSchool sends the message text via the API to its LLM Judge, which is Claude Haiku 4.5 prompted to look for self-harm and mental distress concerns. If that judge flags the message, or if another of MagicSchool's moderation tools does, the teacher is alerted immediately. Either kind of flag is enough.